**What should my CI job export so it authenticates through our admin federation rule?**

*New to Workload Identity Federation on Claude Platform. I have a few IDs and a JWT file.*

The Anthropic SDK and the `ant` CLI both read these variables: the `org:admin` rule's ID, your organization ID, the rule's target service account, and the workload's identity token.

```bash
export ANTHROPIC_FEDERATION_RULE_ID=fdrl_...
export ANTHROPIC_ORGANIZATION_ID=00000000-0000-0000-0000-000000000000
export ANTHROPIC_SERVICE_ACCOUNT_ID=svac_...
export ANTHROPIC_IDENTITY_TOKEN_FILE=/path/to/jwt
unset ANTHROPIC_API_KEY ANTHROPIC_AUTH_TOKEN
```

`ANTHROPIC_IDENTITY_TOKEN` is the alternative to the file variable. The last line matters: `ANTHROPIC_API_KEY` and `ANTHROPIC_AUTH_TOKEN` each take precedence over federation, so the job must unset both. Add a workspace only if the rule is enabled for all workspaces or more than one.